**Q: We have several IDs floating around for the same account. Will data-context-extractor ask about that?**

It will, under its Primary Identifiers question. The data-context-extractor skill, part of the Data Analyst plugin in Anthropic's knowledge-work-plugins repository, directs Claude to ask while creating a new skill: "What's the main identifier for a [customer/user/account]? Are there multiple IDs for the same entity?" Three distinctions are flagged for Claude to listen for in your reply: primary keys vs business keys, UUID vs integer IDs, and any legacy ID systems. If your accounts carry both an old integer ID and a newer UUID, for instance, this is the question where you would explain that.